`trust_grants`, `external_id` and `external_user_onboarded_at` were removed from the beta user profiles resource in version 2.17.0 of Anthropic's `ant` CLI, released on 2026-12-07. The type for `trust_grants` was removed with it. Each field has a replacement: `programs` stands in for `trust_grants`, `external_user_details.reference_id` for `external_id`, and `external_user_details.onboarded_at` for `external_user_onboarded_at`.